# How Claude Code Meters Usage

Claude Code meters usage according to how you signed in. There are two routes, a Claude Enterprise seat and an API key, and apart from metering Claude Code behaves the same way on both.

**The Enterprise seat.** A person who signs in with a Claude Enterprise seat, either through Claude Desktop or by typing `/login` in the terminal, draws on a pool of usage that is included in the organization's plan. The pool resets on a rolling window. When it runs out, Claude Code shows a message of the form "limit reached, resets at *time*". Seat holders generally have no reason to think about tokens, the units in which model input and output are counted, until they reach that limit.

**The API key.** A key from the Console, Bedrock, Vertex, or Microsoft Foundry puts Claude Code on pay-as-you-go terms. Usage is billed per token to the cloud or Console account that owns the key. This route has no hard stop, so the account is charged for whatever it uses.

| Sign-in | What you get | Running out |
| --- | --- | --- |
| Enterprise seat | Included pool, reset on a rolling window | "limit reached" message with a reset time |
| API key | Per-token billing | No hard stop; charges continue |

Since nothing interrupts an API key session as its cost rises, the person at the keyboard has to check. The `/cost` command serves that purpose:

```
/cost
```

For API key users it reports the running spend for the current session.